**Auto mode and public diagram renderer links in Claude Code**

Auto mode in Claude Code changed how it classifies one kind of link in version 2.1.261, released on September 4, 2026. A link that packs content into the URL of a public diagram renderer began to count as an upload to that site. As a result, such a link is no longer auto-approved, with one exception: the user asked for it.